**Can I see how many Claude Code sessions versus Cowork sessions used a given plugin? And why are some of those values null?**

Yes. Each row from the Claude API's Get Plugin Usage endpoint (`/v1/organizations/analytics/plugins`) carries two per-product objects. `claude_code_metrics.distinct_session_plugin_used_count` is the number of distinct Claude Code sessions in which the plugin was invoked, and `cowork_metrics.distinct_session_plugin_used_count` is the equivalent for distinct Cowork sessions:

```json
"claude_code_metrics": {
  "distinct_session_plugin_used_count": 0
},
"cowork_metrics": {
  "distinct_session_plugin_used_count": 0
}
```

Either field is null on aggregated rows where a distinct count cannot be computed. A null there means the count is unavailable for that row, which differs from zero sessions.